When a user changes a password that Claude Duet signs in with, the edit happens in one place. Adding a new password or updating an old one is done a single time in the password manager, and Claude Duet holds no second copy for the user to keep current. This arrangement, built on logins the user saved earlier, belongs to the 1Password connector for Claude Duet.